**`clear_at` on mid-conversation system messages**

`clear_at` is the field behind turn-scoped system messages, a beta announced on September 1, 2026. It goes on a `role: "system"` message placed mid-conversation:

```
clear_at: "next_user_message"
```

A message marked this way renders for the current turn only. Afterwards it remains in the history at no token cost. Per-turn reminders therefore don't accumulate, and they invalidate neither the prompt cache nor later thinking blocks. Requests need the `mid-conversation-system-clear-at-2026-08-21` beta header.